**Creating `claude-runner-environment-secret`**

`claude-runner-environment-secret` is the Kubernetes Secret that supplies the environment secret to Claude Code self-hosted runners, in public beta on Team and Enterprise plans. Create the namespace first, then write the secret to a local file so it never appears in shell history:

```bash
kubectl create namespace claude-runners
(umask 077 && cat > ./environment-secret)
```

Paste the value from the admin UI's **Copy environment key** step, press Enter, then Ctrl-D. Create the Secret, and delete the local file afterward:

```bash
kubectl create secret generic claude-runner-environment-secret -n claude-runners --from-file=environment-secret=./environment-secret
```